Finding trends and inspiration in competitors' ad libraries is one stated use of a plugin in the Claude marketplace. By the account in its listing, the same plugin also opens up demographic breakdowns, creative transcripts and performance reports to the person using it. The plugin that makes these claims is Motion Creative Analytics, which connects Claude to a user's Meta ad data.